Anthropic Interviewer responses from sessions completed on or after March 23, 2026 may be combined with aggregated, privacy-preserving summaries of the participant's Claude usage data. Anthropic's purpose is to better understand how the perspectives that people share in this research survey tool relate to the ways people use Claude. The analysis is carried out with automated techniques that group related responses together.